**Q: I set `otlpContentCapture` to an empty list, so why do Cowork events still show people's folder paths?**

Folder paths count as metadata, and content capture doesn't govern them. Cowork's OpenTelemetry events include `workspace.host_paths`, which holds the paths of the folders a user connects to a task. Neither content capture setting controls this attribute, so the paths are exported even when the `otlpContentCapture` key has this value:

```
[]
```

The fix belongs in your telemetry backend. If folder names can be sensitive, configure the backend to filter or redact `workspace.host_paths`. This applies to Cowork monitoring on Team and Enterprise plans, where events are exported once an admin configures the OTLP endpoint.